Reaching Claude on GCP Vertex AI from a GitHub workflow starts with signing in to Google Cloud by OIDC (OpenID Connect). In the example workflow for Claude Code Action, that sign-in happens ahead of the step that sets `use_vertex: "true"`, and it takes two secrets: one for the workload identity provider and one for the service account. The action performing it is `google-github-actions/auth@v2`.

```yaml
- name: Authenticate to Google Cloud
  uses: google-github-actions/auth@v2
  with:
    workload_identity_provider: ${{ secrets.GCP_WORKLOAD_IDENTITY_PROVIDER }}
    service_account: ${{ secrets.GCP_SERVICE_ACCOUNT }}
```